**Q: How do I verify a stored secret for Claude Code's self-hosted Agent Proxy? I'd normally `cat` the file.**

Don't print the value. Run the check as the proxy's account, and look at the value's size instead of its contents.

A private key has its own check. The proxy expects the unencrypted key's PEM text, base64-encoded with no line breaks, for OAuth 2.0 client credentials or JWT bearer. This command decodes the stored file and passes the result to OpenSSL without showing the key:

```bash
base64 -d <file> | openssl pkey -noout -passin pass:
```

Replace `<file>` with the path of the file that holds the base64 text, and run the command as the proxy's account.